**What happens when a fallback credit token is altered or truncated**

Suppose code shortens or edits the credit token between a refusal and the retry on a fallback model. That token is what spares the retry from paying a second time to cache the conversation, under the fallback credit beta `fallback-credit-2026-07-01`. The Claude API rejects a damaged token with status 400 and type `invalid_request_error`. Passing the value along unchanged solves the problem, and so does dropping it from the retry. The message to look for is:

```text
fallback_credit_token: invalid or malformed
```